Aligning a vendor's incentives with its customers' aim of higher automation rates is the effect that Anthropic's case study attributes to one outcome-based pricing model in financial services support. More complex resolutions fall into tiered pricing under this model, which was called profitable and credited with letting teams automate complex resolutions. The vendor is Gradient Labs, a European company building on Claude.